Chronograph, a private equity portfolio monitoring company, implemented Claude Enterprise through a structured rollout lasting two months. According to Anthropic's case study, the first month went to establishing knowledge-sharing systems, with searchable databases of successful prompts, Projects (Claude's feature for collaboration) and Artifacts (used for rapid prototyping). In the second month the company launched "AI Salons," sessions in which colleagues demonstrate real-world applications, and these accelerated adoption across teams.